# Decision Guide: Requests to Remove Default Zoom Meeting SDK Buttons

This guide follows the answer pattern recommended by "Web Component View: UI Customization and Limitations", a reference in the partner-built Zoom plugin for Claude. It applies when someone wants built-in controls such as Participants, Audio, Video or Share taken out of the Zoom Meeting SDK web interface.

**Know the mismatch.** The reference describes a gap between forum expectations and what the SDK offers. Adding custom toolbar buttons is supported. "Removing all built-in controls" is not always supported, and hacking the Zoom UI with CSS is brittle and can break when the SDK is updated.

**Ask two things first.** Find out which exact controls the person wants removed, and why. The reason falls under either user experience (UX) or compliance, and it decides the branch.

**If the reason is compliance or policy.** A requirement such as "prevent recording/screen capture" should be treated as not solvable purely via the SDK UI.

**If the reason is UX.** Prefer the supported `customize` options, which Component View accepts through `client.init({ customize: { ... } })`. Where no supported option fits the request, set expectations about what is and isn't controllable.

**If CSS is proposed as the fix.** The reference concedes that CSS selectors can sometimes hide elements, but it advises against making them the primary strategy and lists three drawbacks:

- The approach is fragile.
- It can break accessibility or flow.
- It may violate intended product behavior.

The official customization options come first.